**Three ways a Claude Code mod's pane becomes focused**

A pane drawn by a Claude Code mod (a plugin that adds its own interface) can receive keyboard focus in three ways. The user may click it, which in the terminal works only with fullscreen rendering. The user may press Ctrl+X followed by Tab. Or the mod may request focus as it opens the pane from a command or a press, using `focus: true`. That request succeeds only with an empty prompt and no other holder of keyboard focus, which stops a pane from capturing text someone is still typing.